**My agent deleted a memory, I canceled the worker right afterward, and the memory is still in the store. I thought cancellation did a complete final sync?**

The final pass is only partial. When a self-hosted worker for Claude Managed Agents (beta) is canceled while its session has memory stores attached, it uploads new files and changed files, then removes the store directories from the host. Deletions are the exception: the canceled worker sends none of them.

A memory that the agent deleted therefore remains in the store, unless a sync that ran earlier had already deleted it there. In your case, no sync carried the deletion to the store before the cancellation. Additions and edits from the same session are still uploaded, provided that the worker was canceled and allowed to finish its teardown instead of being killed.